**Troubleshooting: Claude wraps up early under a task budget**

*Applies to:* task budgets on the Claude API (beta, header `task-budgets-2026-03-13`) with a supported model such as `claude-opus-5-6`. A task budget is an advisory token total, set in `output_config.task_budget`, for one agentic loop of thinking, tool calls, tool results and output.

*Symptom:* `claude-opus-5-6` finishes its work sooner than the configured `total` should allow.

*Cause 1: `remaining` is decremented while full history is resent.* The server injects a countdown marker into the conversation and keeps it current as the model generates tokens and processes tool results. That countdown reflects tokens processed in the current loop, not tokens the client resends between requests. A client that sends the entire conversation each time can therefore reach a different count from the one the model is tracking. If it also lowers the optional `remaining` field, the model is given an under-reported budget, the countdown falls faster than it should, and the model finishes early.

*Fix:* Stop mirroring the countdown in client code. Choose a generous budget and let the model pace itself.

*Cause 2: earlier turns are still in the context.* A user message without tool results, such as `{ "role": "user", "content": "Continue." }`, opens a new turn with a fresh budget. Today, though, the countdown still counts history from earlier turns for as long as that history stays in the context.

*Diagnostic limit:* The response cannot confirm either cause directly. The countdown is visible to the model alone, with no remaining-budget field in `usage` and no SDK accessor. Summing token usage across the loop's requests gives a client-side view of spend.